**Provisioning options by plan for Claude with Okta**

An organization on a Claude Team plan that signs in through Okta can have people provisioned the first time they log in with single sign-on (SSO), an approach named JIT provisioning. Having Okta provision assigned people automatically is a different option, limited to Enterprise plans and to Console organizations that are eligible. That automatic option is SCIM provisioning, and Team plan admins leave its configuration step out when setting up the Okta app.